**How a chosen supplier bid gets recorded**

A selection record, capturing who chose a supplier and when, is written only after the buyer announces the decision and gives their name. Before that point there is just a recommendation with arguments on both sides, because the choice is the buyer's to make and the skill does no awarding. For events that a quote set off, the winning bid then travels to `quote-build` in the form of a sourced outside-processing line. Claude for Manufacturing defines this sequence in Step 13 of its supplier-quote-request skill.